**How many kinds of reasoning block can a Claude response hold?**

There are two. When an application uses a supported model such as `claude-haiku-5-5` and lets it reason through a problem ahead of its answer, the reasoning can be represented in the Claude API response by either of two block kinds, so response-handling logic has both to account for. They are called the thinking block and the redacted thinking block. The feature behind them, thinking, is stable on the Claude API, Amazon Bedrock, Claude Platform on AWS, Claude Models on Google Cloud and Microsoft Foundry.